The Code Modernization plugin for Claude Code reports failures as codes rather than text. When a tool call errors or a model call ends a turn, the failure's text is read on the user's machine to pick one code from a fixed list, such as python missing, blocked by a permission rule, timed out, file not found or rate limit. Only the code is sent, at most once per kind per session, and only where the plugin is in use or the failing command names it. An error in the plugin's own scripts is sent as its kind and line, never its message.